When a platform team configures Claude Code for an organization, it has two properties of the configuration to account for. One is that an order of precedence applies, and the other is that certain keys belong to a managed-only category. Both are part of the Claude Code settings system, and the settings reference is where a team looks up precedence and the complete set of managed-only keys.